`async_tools` is an attribute of `anthropic_beta_deployment` that version 0.2.0 of the Anthropic Terraform provider (2026-12-15) introduced. When it is enabled, the agent can keep working and respond to messages while its tool calls run:

```hcl
async_tools = { enabled = {} }
```

A new deployment defaults to `{ disabled = {} }`. Removing the attribute keeps whatever value is current, so async tools are turned off only by writing `{ disabled = {} }`.